A weekly brief that mentions the user's territory and a drafted email that carries the user's name are both examples of personalized output in the partner-built Common Room plugin for Claude. To produce outreach and briefings like these, Claude is directed to draw on the signed-in user's name, title and role. The direction appears in the plugin's guide to the `Me` object, which is where Common Room returns that user's profile.